**Definition of done: cluster tasks on a Claude Enterprise MCP tunnel**

These exit criteria tell a Kubernetes operator whether a task can be closed. Commands use the name `mcp-tunnel`; substitute your install name if it differs. On a research preview tunnel, they apply only from release 3.0.0.

**Release verification** is done when cosign passes. A failing chart or image is neither installed nor run. On `no signatures found`, confirm cosign is version 3 or later, the address is the public one on `us-docker.pkg.dev`, and the digest agrees with the MCP tunnel releases list, then verify again. The task moves to your Anthropic account team if the message persists, or if the error is anything other than that message or `tuf refresh failed`.

**Recovery from an Argo CD sync that failed at setup** is done after three actions in order. Correct the error in `kubectl -n mcp-tunnel logs job/mcp-tunnel-setup`, including a setup rerun when the fix asks for one. Delete what the sync left behind. Start a new sync. An immediate failure repeating the first sync's message calls for one more sync.

**A manual renewal run** for a certificate issued by the setup component consists of four commands against the `mcp-tunnel-cert-renew` CronJob:

```bash
kubectl -n mcp-tunnel create job renew-now --from=cronjob/mcp-tunnel-cert-renew
kubectl -n mcp-tunnel wait --for=condition=complete job/renew-now --timeout=120s
kubectl -n mcp-tunnel logs job/renew-now
kubectl -n mcp-tunnel delete job renew-now
```

The run has succeeded when the log shows `certificate renewal completed successfully`, though the new certificate still has to be put in use.